About one in ten Claude Code session transcripts since mid-May 2026 contained at least one action that the permission classifier refused, in an internal analysis at Gusto. Anthropic, writing in August 2026, read that rate of roughly 10% as a sign that the classifier does real work yet does not slow legitimate tasks. The analysis came from the team of Martin Emde, who works on AI Dev Tools at Gusto, and the refusals it counted were auto mode denials.